**Q: With IP allowlisting on Claude Enterprise, is the IP only checked at login? If someone signs in at the office and then goes home, can they keep working?**

A: The check isn't limited to sign-in. When IP allowlisting is enabled for a Claude Enterprise organization, Anthropic validates the source IP address of every authenticated request against the allowlist that's configured for your organization. A request that comes from an address not on that list is blocked. So a person who signed in from an approved office network and then continues from a home connection whose IP address isn't allowlisted will have those later requests denied. The feature exists on Enterprise plans only.